**When would I actually pick `read_only` when attaching memory? An agent that can't write seems to defeat the purpose.**

Two situations call for it with Claude Managed Agents memory stores (beta). The first is shared reference material. A session that merely consults, say, a team style guide has no need for `read_write`, and reserving write access for sessions that add memories makes it easier to see where a store's growth comes from.

The second is a store that has grown beyond its useful scope. Attach a fresh store for new content and attach the original with `read_only` access. The agent then reads from both and writes only to the new one, which has its own 10,000-memory limit.